**Q: My MCP server's access log shows an HTTP `DELETE` from the client at the end of a connection, and there's an `Mcp-Session-Id` header I never set client-side. What are these?**

Both belong to sessions on legacy Streamable HTTP, meaning MCP before the 2026-07-28 revision. The server assigns a session id, and `Mcp-Session-Id` is the header that carries it. The `DELETE` request is the client tearing that session down.

A legacy connection may have a session id, but it is not required to, so the header won't appear with every server. Modern (2026-07-28) connections have neither: they are sessionless, and the client SDK sends no `DELETE`. The MCP Inspector connects as legacy by default, which you can change with **Protocol Era** in **Server Settings**.